Developers looking for maintained Zoom Apps sample code have two choices labeled Active in the table kept by the Zoom plugin's zoom-apps-sdk skill. The more recent, updated Dec 2025 and using Zoom Apps SDK ^0.16.26, is a vanilla JavaScript Hello World named `zoomapps-sample-js`. The other, updated Oct 2025 and using SDK 0.16.0, combines React with Redis in an advanced example named `zoomapps-advancedsample-react`. Zoom itself publishes both as official samples.